A developer building a tutoring desktop app on Linux wants live video frames from a Zoom session to appear in her Qt window, and she needs to know where those frames arrive. The SDK Wrappers and GUI Integration guide in the partner-built Zoom plugin, kept in the anthropics/knowledge-work-plugins repository, shows how a Qt app receives them from the Zoom Video SDK. She writes a `VideoCallback` class that derives from `IZoomVideoSDKRawDataPipeDelegate` and overrides `onRawDataFrameReceived`. Each frame comes in as a `YUVRawDataI420` pointer, and the guide's helper `convertYUV420ToRGB` turns its buffer, width and height into a `QImage`, the image type that the guide's `QtVideoWidget` paints.

```cpp
class VideoCallback : public IZoomVideoSDKRawDataPipeDelegate {
public:
    void onRawDataFrameReceived(YUVRawDataI420* data) override {
        QImage frame = convertYUV420ToRGB(data->getBuffer(),
                                           data->getWidth(),
                                           data->getHeight());
    }
};
```